**Keeping an event loop from hanging on an unexpected stop reason**

A loop reading a Claude Managed Agents (beta) session stream can hang if it exits only for the idle reason it expected and the session stops for another one, for example a `stop_reason` of `requires_action`. The safeguard is to leave the loop on every idle event without filtering by reason, and also when the session terminates. The event types to match are `session.status_idle` and `session.status_terminated`. Here `stream` comes from `client.beta.sessions.events.stream(session_id)` in the Python SDK:

```python
for event in stream:
    if event.type in ("session.status_idle", "session.status_terminated"):
        break
```